Whether Anthropic connects to an address decides how strictly Workload Identity Federation on Claude Platform validates it. Addresses it fetches need `https`, port `443` and a public DNS hostname that resolves to public IPs; IP literals are refused. An address used purely for string comparison with the JWT `iss` claim escapes those rules and may name an internal host or an unusual port. That exemption covers `issuer_url` in three JSON Web Key Set (JWKS) setups: `explicit_url` mode, `inline` mode, and `discovery` mode once `jwks.discovery_base` is set.